An internal prompt-testing tool at a logistics company lets staff type any model ID. Its developer wants two separate warnings, one for "no such model" and one for "we aren't allowed to use that model", and has been trying to tell them apart by parsing the Claude API's error text.

The response does not contain that distinction. A model that does not exist and a model the organization cannot use both return a 404 `not_found_error`, with a message that starts with `model: <id>`. The Claude API does not reveal whether a model exists to callers who cannot use it.

One combined warning is the accurate design, such as "This model was not found or is not available to our organization." The tool can then help by showing the models the organization can use, which `GET /v1/models` returns.